`client.beta().organization().claude_tag().bundles().create(BundleCreateParams)` in the Anthropic Rust SDK calls `POST /v1/organizations/claude_tag/bundles` to create a Claude Tag bundle. The same beta resource has `retrieve(BundleRetrieveParams)`, a `GET` on `/v1/organizations/claude_tag/bundles/{bundle_id}`, and `update(BundleUpdateParams)`, a `POST` on that path. All three return `BetaClaudeTagBundle` when awaited. `list(BundleListParams)` calls `GET /v1/organizations/claude_tag/bundles` and returns `Page<BetaClaudeTagBundle>`.

```rust
// params is a BundleRetrieveParams; awaiting returns BetaClaudeTagBundle
client.beta().organization().claude_tag().bundles().retrieve(params).await
```